**I've wired plenty of CLI tools together over the years. Mechanically, how did Ramp hook Claude Code up to its test frameworks?**

Through the command-line interface, with ordinary piping. Anthropic's customer story explains that Claude Code can be invoked from the terminal and can process standard input/output streams, much like traditional developer tools. Ramp, the financial operations platform, built extensions on that basis: its engineers pipe inputs and outputs between Claude Code and their testing frameworks. On top of this they create custom abstractions that automate the repetitive cycle of writing code, creating tests and fixing errors. According to the story, all of it runs through familiar interfaces that fit Ramp's existing development environment.